Linked billing is an option that an OAuth app in the Claude Console can add alongside Sign in with Claude, the beta feature that lets people sign in to your product with a Claude account. Only confidential clients, whose back end authenticates the app, can add it. When an app offers both, you test and publish it by following the Linked billing process. The Sign in with Claude rules for sign-in continue to apply to that same app.